**Secret manager option and the life of a deleted secret**

The secret manager feature is optional and exists only in self-hosted Claude Managed Agents. With it, secrets for new vault credentials go to your own secret manager, not to the server's database. Deletion then follows that manager's rules: AWS Secrets Manager and Azure Key Vault let you recover a deleted secret until its recovery period is over. On the hosted service, by contrast, archiving a vault or credential purges its secrets.